The `command` of a Claude Code plugin hook runs through a shell when it has no `args`. In that form, wrap the `${CLAUDE_PLUGIN_ROOT}` path in double quotes so the expanded path stays one shell word:

```json
{
  "type": "command",
  "command": "\"${CLAUDE_PLUGIN_ROOT}/scripts/format.sh\""
}
```

When the hook passes `args`, no shell is involved. Each element of `args` is passed as one argument and needs no quoting.